**Grouping a few related values for Claude**

A prompt template may insert just a handful of short values, such as the height, weight, goal and dietary restrictions of an athlete who needs a meal plan. The amount of text is small, but the values belong together, and Claude can be shown that by collecting them in one labeled block. XML tags provide the label: an opening `<athlete_information>` above the values and a closing `</athlete_information>` below them. Content does not have to be massive for this tagging to make a prompt clearer.